A mixed set of clients, some built on the Anthropic SDK and others on the OpenAI SDK, can all be traced with OpenTelemetry through one Claude Platform option. Someone with the Admin permission adds a destination, using either the Admin API or the Claude Console, and coverage extends to any client. The option works on the Claude API, Claude Platform on AWS, and Claude Models on Google Cloud (Anthropic managed), and its name is API tracing.